# Discounted Cash Flow in the Initiating-Coverage Skill's Valuation Reference

Anthropic's financial-services repository on GitHub bundles skills by financial-services vertical. Its equity-research vertical plugin contains a skill called initiating-coverage, and that skill carries a reference file named `valuation-methodologies.md`. The file explains the three primary methods that equity research uses to value a company: Discounted Cash Flow (DCF), Trading Comparables and Precedent Transactions. A fourth part deals with Valuation Reconciliation.

DCF comes first. It values a company at the present value of the cash flows that the company is projected to generate. The reference says DCF is considered the most theoretically sound valuation method, because it rests on fundamental value creation.

The reference builds a DCF in eight steps:

1. Analyze historical financials.
2. Project revenue.
3. Project operating expenses.
4. Calculate unlevered free cash flow.
5. Determine terminal value.
6. Calculate the weighted average cost of capital (WACC).
7. Discount the cash flows to present value.
8. Calculate enterprise value and equity value.

Step one looks backward before any forecast is made. The analyst collects 3-5 years of historical financials and computes past free cash flow (FCF) with this formula:

```
FCF = EBIT(1-Tax Rate) + D&A - CapEx - Change in NWC
```

EBIT is earnings before interest and taxes, D&A is depreciation and amortization, CapEx is capital expenditures, and NWC is net working capital. The same step asks the analyst to study historical growth rates and margins and to identify trends and cyclicality in the business.